To show one role's name on an approval card, a Slack-style workflow app at an engineering consultancy downloads all of the company's Claude roles and loops until it finds a match. The card already holds the identifier, `rbac_role_01CdEfGhIjKlMnOpQrStUv`.

A direct lookup exists in the Claude Enterprise Admin API. `GET /v1/organizations/rbac_roles/{rbac_role_id}` returns a single custom role by its ID, so the loop can go. The call requires an Enterprise Admin API key with the `read:members` scope. In the Python SDK the method is `retrieve`:

```python
client = anthropic.Anthropic()

role = client.beta.organization.rbac_roles.retrieve("rbac_role_01CdEfGhIjKlMnOpQrStUv")

print(f"id: {role.id}")
print(f"display_name: {role.display_name}")
```

The card prints `display_name` but keeps storing the `id`, since Anthropic might change the name of a role that it provisioned. Custom-role endpoints serve Claude Enterprise organizations only.